**Q: People on my team keep asking to add "MCP servers" to Claude Code. What are those, and is there anything to worry about?**

MCP stands for Model Context Protocol, an open standard released by Anthropic that standardizes how AI models connect with external data sources and tools. Integrating MCP servers with Claude Code adds context and functionality to your software development environment. There is a caution, though. Anthropic's guide "Scaling agentic coding across your organization" warns that while the agentic coding ecosystem moves fast, not all MCP server integrations meet enterprise security standards. The guide accordingly advises conducting a thorough security assessment before approving any MCP server.